**Triage guide: is the stalled session queued or idle?**

A Claude Managed Agents (beta) session in a self-hosted environment can stall without any error. Its state tells you where to look.

**Queued.** No worker is claiming work, and the session waits instead of failing. Call `GET /v1/environments/{environment_id}/work/stats` from your operations tooling and read two fields: `depth` (items waiting to be claimed) and `workers_polling` (workers that polled in the last 30 seconds). When `workers_polling` holds at 0 and the worker uses an environment key, verify that the worker host has both `ANTHROPIC_ENVIRONMENT_KEY` and `ANTHROPIC_ENVIRONMENT_ID` set.

**`idle` with stop reason `requires_action`, soon after a worker claimed it, and no error event.** This pattern matches a memory store that could not be mounted. The worker failed the work item, and the session emitted nothing about it, so the reason has to come from the worker's log. The same stop reason also appears when a tool call awaits your confirmation or when no worker or client serves a custom tool, which the log helps you tell apart from a mount failure.

**Running, but memory looks wrong.** Each kind of memory store failure has its own destination:

| Failure | Where it appears |
| --- | --- |
| Mount | Worker log, and the work item fails |
| Sync | Worker log only; the session is not told |
| Write refused by a read-only store | Tool error delivered to the agent |

For the first two rows, session events contain no error to find, so collect worker logs somewhere you can search them.